**Most of our channels say "Inherit" under Model. What are they inheriting, and how do I keep everything on one model?**

In Claude Tag, **Inherit** appears on a workspace or channel that has no **Model** setting of its own, and it means the model comes from the parent scope. If a channel does have its own setting, that overrides the workspace's. You don't need to trace the chain by hand: the line beneath the setting names the model in use and the scope supplying it.

To hold sessions on a model you picked, choose a specific model in the organization's **Model** row at `claude.ai/admin-settings/claude-tag` instead of leaving it unset. Every scope without an override then follows that choice.